**Q: I do the front-end design for our MCP connector's login page. Is there just one look for the Claude sign-in button? I'm wondering what my choices are before I mock anything up.**

You have two: a light button and a dark button. In both versions, the Claude logo comes first and the words follow it, as in "Continue with Claude" or "Sign in with Claude". Use either the light one or the dark one on your connector's authorization server, next to the other login options on the page.

The HTML, CSS, colors, and logo file are available in the Claude buttons documentation. Signing in with Claude is a beta feature for remote connectors with a Verified directory listing.